Developers who want working code for the Model Context Protocol (MCP) Tasks extension, `io.modelcontextprotocol/tasks`, have a reference implementation to read. The `examples/tasks-v2` directory shows the extension in use, while `core/task_v2.go` contains the implementation itself. Both paths belong to the GitHub repository at github.com/panyam/mcpkit. SEP-2663, the proposal created on 2026-04-27 that defines the extension, cites this project, mcpkit, as its reference implementation.